Curative, the employer health insurer behind the Claude-based contracting agent Gwen, advises experimenting away from protected health information (PHI) first. For a long time Gwen was barred from PHI, so its early mistakes happened in lower-risk settings. "We learned how to do it there and then transferred it over into PHI land," said CEO Fred Turner. As of November 2026, where Curative's agents touch PHI, back-end controls limit what enters a conversation, and agent activity is logged for audit.